Solvely, an education company that builds its learning platform on Claude, also saw efficiency gains inside its development team. Its product managers and designers reported that tasks which took five days were completed in one or two. According to Anthropic's case study of the company, this allowed for rapid iteration using Claude's feedback.